Henrik administers developer machines at an engineering firm. A colleague files a ticket: her agent attaches a plugin folder mid-session, the path is absolute and the folder exists, yet the attempt fails on her work laptop.

Her code calls `reloadPlugins()` with the `addPlugins` option in the TypeScript Agent SDK (Agent SDK v0.3.301 or later, Claude Code v2.1.301 or later), and the rejection reads:

```
reload_plugins add_plugins is disabled by managed settings (disableSideloadFlags)
```

The message points to Henrik's side. It appears when an administrator has turned on `disableSideloadFlags` in managed settings. For the folder to load, the administrator who turned the setting on has to remove it. Until then her session keeps the plugins it already had. Once the setting is gone, she must pass the folder in `addPlugins` again, because a rejected call adds none of the listed folders.